Getting answers with verifiable source passages from Claude does not depend on selecting a special model. Whether an application calls `claude-opus-5-6`, `claude-sonnet-5-6` or `claude-haiku-5-5`, it can ask about a document and receive the supporting text alongside the claims in the reply. The Claude API feature behind this is called citations, and all Claude models support it through the Messages API.